The program manager of a literature review trial has agreed on measures with his sponsors but is unsure how often to look at them. Waiting until the end of the quarter feels too slow. Anthropic's "Enterprise AI Transformation Guide for Life Sciences" recommends two rhythms for pilot success metrics. Track them weekly to catch issues early, and review them monthly to spot trends. Any adjustments should be based on data rather than assumptions. If weekly figures showed daily active users falling in one team, for example, he would see it soon enough to respond. The guide says this routine builds accountability and confidence in the AI program.